**Q: We already pass `--release-idle-session-min`. Why add `--kill-session-after-min` too, and can I set it to something tight?**

Some sessions don't count as idle, and `--kill-session-after-min` is the backstop for them. In Claude Code self-hosted environments, a public beta on Team and Enterprise plans, this runner flag limits each session to the given number of minutes. Your `spawn-runner` hook, which starts the on-demand runners, should pass it to every runner, for example:

```bash
--kill-session-after-min 480
```

Avoid a tight value. Because the limit applies to each session, set it above the longest session you expect.